A make-to-order price can be defended when each cost line shows where its number came from. Three kinds of citation are accepted: standard cost, a purchase price actually paid with its PO and date, or actual cost on one specific earlier work order. The lines are material plus scrap allowance, labor, machine and burden, setup, outside processing and tooling. Hours for labor, machine and setup are taken operation by operation from a ladder (routing, closed-job actuals, confirmed design, first principles), so no one hours rule covers the job. This is Step 4 of quote-build, a skill in Anthropic's Claude for Manufacturing plugin.